**Finding an older model or an unused connector in Claude Code for VS Code**

An older model that seems missing from the list in VS Code's new look may only be folded away, and so may a claude.ai connector you never connected. As of December 1, 2026, such connectors sat behind one row, while older models were placed under "More models". Both list changes were improvements in Claude Code 2.1.334.